**What replaces the while loop**

Dmitri, a freelance developer, has built the same scaffolding for three clients: a loop that calls Claude, a container for running commands, and fragile code for continuing after a disconnect. A fourth client wants an assistant that processes photo archives, and he would rather hand that plumbing off.

With a managed agent on Claude Platform, the agent loop runs on Anthropic's infrastructure, and Dmitri delegates the loop, the sandbox and the resumability. His work follows five steps:

1. Create an agent (model, system prompt, toolset).
2. Create an environment, the place where the agent runs.
3. Create a session, a single run of that agent in that environment.
4. Send events in, such as the user's message.
5. Stream events out as the agent works.

His application has no while loop driving the agent. It sends events and reads events, and it opens the stream before sending the first message.